A moved button or a reorganized menu need not break a workflow that was recorded for Claude. Anthropic's May 13, 2026 guidance, covering Opus 4.6, Sonnet 4.6, Haiku 4.5 and Claude Opus 4.7, says the model treats the whole demonstration as a guide, reasons about the interface that is live on screen, and can locate the matching element instead of clicking the old coordinates blindly. Anthropic names this adaptive, non-strict playback as the key insight of the pattern that Claude in Chrome calls "Teach Mode".